**Q: Memory tool names for a Bedrock agent in Anthropic's Terraform provider: what's the full list?**

There are seven. The Anthropic Terraform provider, which is in public beta, has an `anthropic_beta_bedrock_agent` data source for reading a Managed Agents agent on Amazon Bedrock. Its memory toolset, `memory_toolset_20261030`, uses these identifiers:

- "memory_list"
- "memory_read"
- "memory_search"
- "memory_write"
- "memory_str_replace"
- "memory_append"
- "memory_delete"

These seven strings are the available values for two attributes of each entry in `tools.memory_toolset_20261030.configs`: `name`, the memory tool identifier, and `type`, which holds the same value as `name`. Both attributes are read-only strings.